No HIPAA eligibility, and no zero data retention (ZDR) eligibility unless the deployment is self-hosted Managed Agents under Legacy ZDR: that pair of statuses describes data handling in Claude Managed Agents, which is in beta. The pair attaches to three API paths, one each for agents, sessions and environments. Those endpoints are `/v1/agents`, `/v1/sessions` and `/v1/environments`.